A translation agency's agent pauses for long document jobs, and its loop ends every pause with the same "ok", which says nothing about what happened.

For async tools on the Claude API (on supporting models), Anthropic recommends wording for the answer to a `wait` call that tells Claude how the wait ended. A late result is one sent after a call's first result.

| The message with the answer | `content` |
| --- | --- |
| Has a late result, running or final | `A result arrived.` |
| Has none, and leaves a call running | `No news. The wait ended after {seconds} seconds.` |
| Has none, and leaves no call running | `No call is running.` |

`{seconds}` is the number of whole seconds that the application held the wait call unanswered, or `0` if it didn't hold it. The API doesn't check this wording.